**Worked example: approving sandbox paths on request in Claude Code**

Mara keeps personal notes in `~/Notes` and finished work in `~/Reports`. She wants to decide each time whether a sandboxed command may use those folders. Claude Code v2.1.354 or later offers `sandbox.filesystem.ask` for this: a list of paths that the user approves before sandboxed commands use them. The key is unset by default and valid in any settings file. She adds it to her user settings, `~/.claude/settings.json`:

```json
{
  "sandbox": {
    "filesystem": {
      "ask": [
        "~/Notes",
        { "path": "~/Reports", "access": "write", "yesLasts": "session" }
      ]
    }
  }
}
```

The first entry is a plain path string, so access to `~/Notes` is blocked until she allows it. The second is an object with a `path` field, and it uses two of the three optional fields. Setting `access` to `"write"` blocks only writes to `~/Reports`. Setting `yesLasts` to `"session"` removes the choice to save the approval for later sessions. The third field, `reason`, supplies text for the permission prompt. It would work in her user settings, but Claude Code ignores it in project and local settings.

During a session, a sandboxed command tries to read `~/Notes` and fails. Because the command's error names the path, a permission prompt appears once Claude finishes responding. Mara approves, and the approval holds for the current session.

If the prompt offers **always**, choosing it saves an allow rule. She can delete that rule later in `/permissions`.